An instructor is writing a setup checklist for a weekend workshop where attendees build a book-club discussion bot with Claude in Amazon Bedrock, the Messages API service on the `bedrock-mantle` endpoint. Some attendees cannot install much software on their laptops, so the checklist must separate what is required from what is merely handy.

One item is mandatory: an AWS account in which Amazon Bedrock model access is enabled for the Claude models the bot will use. If the workshop uses Claude Haiku 4.5, for example, access to that model has to be enabled. The model access page is in the AWS console at `https://console.aws.amazon.com/bedrock/home#/modelaccess`.

The AWS CLI, Amazon's command-line tool, goes in the optional column. Installing and configuring it serves credential management, and attendees who skip it still meet the prerequisites for Claude in Amazon Bedrock.